**Work items and how they are stopped in a self-hosted environment (Claude API, beta)**

A self-hosted environment on the Claude API organizes its activity into work items. A work item is one unit of work, and the API represents it with a resource called `BetaSelfHostedWork`. Two events put a work item in the queue. The first is the creation of a session. The second is the arrival of a new message at a session that has been dormant for a long time. On the other side of the queue is the environment worker, which polls for work and executes it in a self-hosted sandbox.

When a work item needs to end, the operation to use is Stop Work, a beta endpoint:

```
POST /v1/environments/{environment_id}/work/{work_id}/stop
```

The path shows how work items are addressed. A work item is identified together with its environment, so the request carries two path parameters, both strings. `environment_id` names the environment, and `work_id` names the work item that should stop. Neither value goes in the request body.

Stop Work initiates a shutdown of one of two kinds, graceful or forced. The same URL and the same HTTP method serve both kinds.

A successful call returns a `BetaSelfHostedWork` object, the work resource itself.

Consider a team whose worker polls an environment and has begun executing a work item that was queued when a new session was created. If the team decides that this item should not continue, it takes the environment's ID and the work item's ID, places them in the two path positions, and sends the `POST`. The reply is the `BetaSelfHostedWork` object for that item.